The address social.makebox.ai is where the AI Social Hub connector connects. That connector is one half of a two-part package, and the other half is a component called social-workflow. Both are included in a single plugin in the Claude marketplace, which carries the name AI Social Hub by MakeBox.